**I exported CLAUDE_CODE_SCROLL_SPEED and it works elsewhere, but nothing changes in my JetBrains IDE's terminal. Did I set it wrong?**

Your setup is probably fine. `CLAUDE_CODE_SCROLL_SPEED` multiplies the base wheel scroll distance in Claude Code's fullscreen rendering (a research preview), but Claude Code deliberately disregards it in the JetBrains IDE terminal and uses its own scroll handling there.

The reason is the event rate. That terminal emits scroll events far more often than other emulators do, so a multiplier tuned for a different terminal would overshoot. The interactive `/scroll-speed` command isn't a workaround either, as it isn't available in the JetBrains IDE terminal.